Dana runs IT for a regional engineering firm of several hundred people, all on a Claude Enterprise plan. Her finance director asked her whether the company can decide which Claude models staff get to use, or whether everyone simply sees everything.

She can answer yes. On July 1, 2026, the Claude changelog announced model entitlements under the headline "Enterprise admins can now control model access for their team." The feature is in beta and is for Enterprise accounts. An entitlement here is an admin's decision about which models, and which effort levels, are available to users. Admins can also set a default model. Dana will find the controls on the model settings page in Admin settings. When she reports back, she should mention the beta status.